At the end of a long build session, the technical cofounder of a farm-equipment marketplace has a working agent but a hazy memory of everything that got created. She wants a clear recap and a sense of what to do next.

Anthropic's launch-your-agent skill for Claude Code does not write its own ending. Its final move is to invoke `/wrap-up`, which owns the close. That command reopens the overview page, `agent-overview.html`, and gives her four things:

- a recap table of the primitives, the Claude Managed Agents building blocks she now owns
- the run log
- 1–2 tailored extensions
- a hygiene sweep

She isn't limited to that one moment. The repository's README says `/wrap-up` can also be run any time later to refresh the overview page, recap every primitive and suggest the next 1–2 upgrades.